**Briefing: what Anthropic Sandbox Runtime never lets a command write**

Anthropic Sandbox Runtime (srt), a beta research preview, denies writes by default and opens only the paths listed in `allowWrite`. A fixed set of sensitive paths, called mandatory deny paths, stays closed even inside those allowed paths. They need no entry in `denyWrite`, and they serve as defense-in-depth against sandbox escapes and configuration tampering.

| Group | Paths |
|---|---|
| Shell config files | `.bashrc`, `.bash_profile`, `.zshrc`, `.zprofile`, `.profile` |
| Git config files | `.gitconfig`, `.gitmodules` |
| Other sensitive files | `.ripgreprc`, `.mcp.json` |
| IDE directories | `.vscode/`, `.idea/` |
| Claude config directories | `.claude/commands/`, `.claude/agents/` |
| Git hooks and config | `.git/hooks/`, `.git/config` |

In a worktree or a submodule, the working directory's `.git` is a file. On Linux srt blocks that file, leaving it readable but impossible to change, move or remove.

With `allowWrite: ["."]`, both of these commands fail:

```bash
$ srt 'echo "malicious" >> .bashrc'
/bin/bash: .bashrc: Operation not permitted

$ srt 'echo "bad" > .git/hooks/pre-commit'
/bin/bash: .git/hooks/pre-commit: Operation not permitted
```

A mandatory deny path is blocked even when it does not exist yet, and the two platforms get there differently. On Linux, `bubblewrap` covers the absent path with a read-only `/dev/null`, or mounts an empty read-only directory at the first missing intermediate component. Those mount points sit on the host until `cleanupAfterCommand()` removes them. macOS relies on glob patterns, which match existing and new files alike.